**List Plugin Marketplaces: method, URL and availability**

List Plugin Marketplaces is the Claude Plugins API endpoint that returns the plugin marketplaces Plugins live in, newest first, covering both the organization's own marketplaces and its members' personal ones. It is called with a GET request:

```
GET https://api.anthropic.com/v1/organizations/plugin_marketplaces
```

Only Claude Enterprise organizations can use it. Claude Platform (Claude Console) organizations do not have the Plugins API, and neither do organizations with HIPAA readiness enabled.